# How to launch a dynamic workflow from the Python Agent SDK

A dynamic workflow is a Claude Code feature in which Claude writes a JavaScript orchestration script and hands it to the Workflow tool, whose runtime runs subagents in the background. These steps follow a Claude Cookbook example published July 22, 2026.

**1. Build the options.** Put `"Workflow"` in the allowlist next to the file tools. `WORKSPACE` and `MODEL` are your own working folder and model name.

```python
options = ClaudeAgentOptions(
    cwd=str(WORKSPACE),
    model=MODEL,
    allowed_tools=["Read", "Write", "Edit", "Glob", "Grep", "Workflow"],
    permission_mode="acceptEdits",
    max_turns=40,
    setting_sources=[],
)
```

The empty `setting_sources` list keeps the run self-contained, because neither user nor project Claude Code settings get loaded. The SDK shows no interactive permission prompts, so the explicit allowlist matters, and the workflow's subagents inherit it.

**2. Keep the last result.** Launching the workflow is one turn and finishing it is another, so `query()` yields a `ResultMessage` for each. Overwrite on every one and report after the loop.

```python
info = {"result": None, "cost_usd": None, "script_path": None}
async for msg in query(prompt=prompt, options=options):
    if isinstance(msg, ResultMessage):
        info["result"] = msg.result
        info["cost_usd"] = msg.total_cost_usd
```

**3. Capture the script path.** The runtime saves the script under your session's directory in `~/.claude/projects/` and names that file in the Workflow tool result. The example searches the text of each `ToolResultBlock` with this pattern:

```python
SCRIPT_PATH_RE = re.compile(r"Script file: (.+?\.js)")
```

Scraping that text is a demo convenience, not a stable API. Once the run ends, open the captured file to see how Claude divided the work among agents.